**The Claude Community**

The Claude Community is Anthropic's name for the people who gather around Claude, in person and online. Anthropic presents it under the heading "Where problem solvers think together" and invites people to get involved for three purposes: to share solutions, to help each other, and to "push the boundaries of what's possible with AI." Its page is at claude.com/community.